SCIM provisioning for Claude with Ping Identity is limited to Enterprise plans and eligible Console organizations. The limit holds for both PingOne and PingFederate. Claude Team plans do not have SCIM, so an admin on a Team plan skips the SCIM step of the Ping single sign-on setup and can use JIT (just-in-time) provisioning instead.